A context header rendered into `messages[0]` on every Claude API request, holding a session date, environment details or instructions, alters the start of the conversation that earlier `thinking` blocks were signed against. Taking text out of that opening user message mid-conversation does so as well. Either edit fails the preserved-thinking prefix check. State the context a single time, leave it fixed, and describe what changed in a newly appended message. The diagnosis shows kind `blocks_removed` or `blocks_modified`, frequently with `system` in `sections`, under the pattern `first_message_rewritten`.